**A one-line warning at startup**

Tomás, a freelance web developer, starts Claude Code and sees a line he hasn't seen before:

```
Claude Code's fullscreen renderer didn't finish starting last time on this machine
```

He wonders whether he has to reinstall anything to get his flicker-free display with mouse support back.

He doesn't. The display he misses is fullscreen rendering, a research preview in the Claude Code CLI. This message appears after one failed start, meaning a fullscreen session crashed before it had started successfully. Claude Code runs the current session in the classic renderer and tries fullscreen rendering again in the next session Tomás starts.

A second failed start would be handled differently. Claude Code would print another message and stay in the classic renderer until he updates it or runs `/tui fullscreen`. This fallback applies from v2.1.236 onward.